"I can't get my onboarding guide listed again," a trainer writes to the help desk, "but my trainees can still open it." Omar, who staffs the desk, suspects that an administrator did something to the artifact. He checks the Claude Compliance API activity feed for one type:

```
GET /v1/compliance/activities?activity_types[]=claude_artifact_listing_lock_updated
```

`claude_artifact_listing_lock_updated` is recorded when an organization admin locks an artifact as unlisted, which stops its owner from listing it again. The same activity type is recorded when an admin removes the lock. This matches both halves of the trainer's complaint, because a lock does not change who can open the artifact. Changes to access would show up under a different type, `claude_artifact_sharing_updated`.